Kwame is debugging a test server on his laptop with Claude Code open. The session already has his MCP servers connected and permissions arranged how he likes, and he wants the local log file checked every minute for the next half hour without setting any of that up again.

The `/loop` command in Claude Code is a good match. A `/loop` task runs on his machine, can access local files, and inherits both MCP servers and permission prompts from the session. Its minimum interval is 1 minute, so his cadence is allowed:

```text
/loop 1m check the server log for new errors
```

The task has two requirements. Kwame's machine must stay on, and the session must remain open.